Zite is a plugin listed in the Claude marketplace on claude.com, at claude.com/marketplace/plugins/zite. Its tagline reads "Manage and query your Zite data". The listing carries an "Add to Claude" link, which opens in a new tab, and describes a plugin that works with a user's private Zite workspace data through Claude.